Will the model have stored a key lookup result before it vanishes? When context editing (Claude API beta `context-management-2025-06-27`) clears tool results, Claude Opus 5.6 and Claude Sonnet 5.6 are not told beforehand, so the answer can't be assumed. One approach is empirical: run the agent and check that it saves what it needs to memory early enough. The other approach is configuration: put the tool that produces those results in `exclude_tools`.